**Trying out a Linked billing app**

When the goal is to check an app that uses Linked billing, a feature of Claude Platform OAuth, the testing work includes adding users to the app for that purpose. The name for them is test users. A developer planning such tests should allow for the platform's prerelease status: as a Beta Service, Claude Platform OAuth may behave differently later in the beta, may alter its parameters or endpoints, and might not be fit for production use.